Changing your mind about cost after an eval has been set up is not a problem in the `/claude-api build-eval` workflow for Claude apps. Whatever metrics were selected, the runner that executes the cases keeps each one's `model` and `usage`, so a `cost_usd` figure can still be introduced afterwards. The selection itself is purely a display setting, held as `perf_fields`.